**Q: Which Claude models have the full set of AI-content marks, with no sampling-parameter footnote?**

These models support all three categories of marking:

- Claude Fable 5.2, Fable 5.1, and Fable 5
- Claude Mythos 5.2, Mythos 5.1, and Mythos 5
- Claude Opus 5.5, Opus 5, Opus 4.8, and Opus 4.7
- Claude Sonnet 5.5 and Sonnet 5
- Claude Haiku 5.5

The three categories are text watermarks on first-party surfaces, text watermarks in cloud partner output (AWS, Google Cloud, Microsoft Foundry), and Content Credentials in files, which are signed provenance metadata following the C2PA standard. Anthropic's caveat about non-default temperature, top_p, or top_k names other models, not these. Content Credentials still apply only where a platform offers Claude's file generation features.